The front end of a drone survey company's skills portal is being built while the back end still waits for credentials, so the developer needs realistic test data for a half-finished Claude course.

This is how an in-progress Claude Academy enrollment looks in the Admin API:

```json
{
  "type": "academy_enrollment",
  "id": "acen_01JABCDEFGHXYZ",
  "actor": {
    "type": "user_actor",
    "user_id": "user_01J3K4L5M6N7P8",
    "email_address": "sam@example.com"
  },
  "course_id": "acco_tk9do23ky8ac",
  "course_title": "Claude Code 101",
  "status": {
    "type": "in_progress"
  },
  "created_at": "2026-10-03T16:20:00Z",
  "updated_at": "2026-10-04T09:12:30.500000Z",
  "badge_issued_at": null
}
```

Several details are worth keeping in the fixture. The member sits inside an `actor` object, and `status` is an object rather than a string. There is no `completed_at` in it, because only a `completed` status has that field. Times are in UTC, and `updated_at` here has fractional seconds while `created_at` doesn't.